# Worked example: swapping 300 ranges on a 600-range IP allowlist

A company's IP allowlist holds 600 ranges, and 300 of them must be replaced by 300 new ones. It uses the Claude Admin API's IP allowlist endpoints (beta, header `admin-ip-allowlist-2026-10-22`), where each write sends the complete list.

**Count the changes.** Every added or removed range is one change, so the swap is 600 changes. One request allows at most 450 additions plus removals, which means at least two writes.

**Check the other limits.** The list can hold 1,000 ranges, and 600 + 300 = 900 fits. No new range may be broader than `/8` for IPv4 or `/32` for IPv6. Existing ranges or lists that already exceed the limits can stay.

**Write 1.** Read the list, then send all 600 ranges plus the 300 new ones. Additions go before the removals they replace, because each intermediate list takes effect. The caller's own address stays in every list for the same reason.

**Write 2.** After traffic has moved, build from the previous response, including its `ip_ranges_version` (the identifier of that list), and leave out the 300 old ranges.

Had the list started at 1,000, old and new ranges couldn't coexist. The first step would then be removing unused ranges or merging several into a broader one.

**Interruptions.** A 409 `ip_allowlist_version_mismatch` means the version sent doesn't match the stored list: read again, apply the change, and resend. A 409 `ip_allowlist_busy` means another change to the organization was in progress: wait a few seconds and send the request again.

Each organization gets 300 reads and 60 writes per minute, counted apart from other Admin API endpoints. A write that changes nothing still counts. On a 429, wait for the time in the `retry-after` header.